**Finding the conversation that belonged to a branch**

Three weeks ago Daniel had an agent work on a payments fix. He remembers the Git branch but not the conversation, and he has been opening old ones at random.

With the Python Agent SDK he can filter on `SDKSessionInfo`, the metadata that `list_sessions()` returns for each past session. `git_branch` is the Git branch at the end of the session, so a session that switched branches reports the last one. `cwd` is the session's working directory. `first_prompt` is the first meaningful user prompt, which reminds him what he asked for. `tag` is the user-set session tag, assigned with `tag_session()`. All four can be `None`.

```python
from claude_agent_sdk import list_sessions

for s in list_sessions():
    if s.git_branch == "fix-payments":
        print(s.session_id, s.cwd, s.first_prompt, s.tag)
```